**Decision guide: a connector or computer use in Claude Cowork?**

Claude Cowork can reach your tools in more than one way. A connector is a direct integration with a service such as Gmail, Google Drive, Microsoft 365, or Slack. Computer use, which is in beta, has Claude operate your desktop apps through the screen by clicking and typing. The questions below help you decide what to set up.

*Is computer use available on your plan?* It is offered on Pro, Max, and Ultra plans only. On a Team or Enterprise plan it isn't available at this time, so screen interaction is not an option there.

*Does the tool have a connector?* If so, connect it. Working through the screen is slower than using a direct integration, and tasks take longer as a result. Pulling Slack messages through the Slack connection takes seconds, while navigating Slack on screen takes much longer and is more error-prone. Wherever possible, connect the tools you use most.

*Is it a desktop app with no connector?* Computer use fits this case, for example a specialized tool your team relies on. Once the feature is enabled, open Cowork or Claude Code in Claude Desktop, begin a session, and describe a task involving that app. Claude requests permission for the app before it proceeds. Don't grant access to sensitive apps such as banking, healthcare, or government software.

*Did the result fall short?* Anthropic released computer use early because the capability improves with real usage. When something doesn't work as expected, report it with the in-app feedback button.